**`enableWeakerNestedSandbox` in the TypeScript Agent SDK**

`enableWeakerNestedSandbox` is an optional boolean field of `SandboxSettings`, the configuration type that `query()` accepts as its `sandbox` option in the TypeScript Agent SDK (`@anthropic-ai/claude-agent-sdk`). Setting it to `true` enables a weaker nested sandbox, which exists for compatibility. The default is `false`, so the weaker mode is off unless you ask for it explicitly.

```typescript
options: {
  sandbox: { enabled: true, enableWeakerNestedSandbox: true }
}
```